**A blocked run or an undone change**

Calling the update API directly on an agent that is managed as code leads to one of two problems. Either the next run of the tool is refused, or the next run restores the old model. Refusal is how `ant apply` responds, and the revert comes from `terraform apply`. To avoid both when migrating a Claude Managed Agents (beta) agent, write the `model` object, with the new ID and its settings, into the agent's file for `ant apply` or into the agent's resource for the Terraform provider.